**Q: Which credentials does the Anthropic Terraform provider pick up on Google Cloud, and will any role on the project let me create workspaces?**

For Claude Models on Google Cloud (Anthropic managed), selected with `platform = "google_cloud"`, the provider authenticates with Application Default Credentials. Whichever account stands behind those credentials must have an IAM role on the project named in `google_cloud_project`.

Creating workspaces takes a specific role. Resources that act on your entire organization need `roles/claude.admin`, and two examples are `anthropic_workspace` and `anthropic_external_key`. A configuration containing this resource therefore has to run under an account with that role:

```hcl
resource "anthropic_workspace" "research" {
  name = "research"
}
```